Goodnotes is listed in the Claude marketplace under the tagline "Turn AI insights into documents". The listing says that Goodnotes instantly converts AI conversations into editable Goodnotes files. In practice, that describes a step from a chat to a file: material from the conversation becomes a document in the Goodnotes format, and that document can still be changed afterward.